**Q: What is Anthropic's regulator email actually for?**

It is reserved for three purposes. The first is giving government authorities and regulators a point of contact at Anthropic, the maker of Claude. The second is official requests for information or documentation. The third is governmental submissions to remove content. Anthropic calls this email address its designated point of contact for authorities and regulators, and the address appears in the Claude Help Center article "Point of Contact for Authorities and Regulators." Other types of inquiries are directed to separate mechanisms. A user who wants content removed, for example, uses Anthropic's Illegal Content Reporting mechanisms.